**How to prepare for a full end-to-end RAG evaluation run**

The Python notebook in the Claude Cookbook's "Retrieval augmented generation" guide (July 2, 2024) evaluates a retrieval augmented generation pipeline on 100 questions. For each one, a model generates an answer and a judge model grades it against a reference. The evaluation is meant to mirror a production system and can take a while.

1. **Look up your rate limits.** A full run may hit rate limits, depending on your usage tier. As a reference answer in the guide's July 2024 evaluation set states, API rate limits can be viewed in the Rate Limits tab of Anthropic's Developer Console.

2. **Know the neighboring tabs.** Another reference answer in the same set gave June 27, 2024 as the release date for the Usage, Cost and Rate Limits tabs, which covered API usage, billing details and rate limits.

3. **Decide whether to run everything.** If you need to conserve tokens, consider skipping the full end-to-end evaluation.

4. **Estimate the time.** In the recorded summary-indexing run, with Claude 3 Haiku generating and Claude 3.5 Sonnet judging, early questions averaged roughly 4.5 to 6 seconds each. At that pace, 100 questions would take about 7.5 to 10 minutes.

5. **Watch the running accuracy.** The evaluation prints a score as it proceeds. The recorded run showed this line after ten questions, eight of which were judged correct:

```
Processed 10/100 questions. Current Accuracy: 0.8000
```

That figure covers only the first tenth of the set and is not the final result. Expect different absolute values when you re-run the notebook on current models.